**Q: Does the Anthropic Go SDK support Workload Identity Federation? I also need the token exchange to target a particular workspace.**

It supports both, and you need version 1.40.0 or later for the combination. Version 1.39.0 of anthropic-sdk-go, released 2026-05-04, added Workload Identity Federation, interactive OAuth and auth profiles to the client. It also added a default HTTP client with a timeout and support for setting headers via the environment. One day later, version 1.40.0 (2026-05-05) allowed targeting a workspace for OIDC (OpenID Connect) federation token exchange. Version 1.39.0 alone gives you federation without the workspace targeting.